Since Monday, a mobile developer's Claude Code sessions have been denying commands for no clear reason. He has three add-ons installed and has been uninstalling them one at a time, reinstalling each after every test.

A faster first check exists. His add-ons are mods, plugins that run code inside Claude Code and can deny or rewrite tool calls. Safe mode turns users' mods off for a session:

```bash
claude --safe-mode
```

If the denials stop, one of his mods is the likely cause. If they continue, he should look elsewhere.

One exception matters on company machines. From Claude Code v2.1.326, mods that count as the organization's own stay on in safe mode. A problem caused by a mod his employer deployed through managed settings would still show up in a safe-mode session on those versions.